**Q: Am I right that the Metaview plugin for Claude is just a search box for recruiting data? We already have plenty of ways to look things up.**

No, the plugin is described as doing more than search. According to Metaview's listing in the Claude marketplace, the plugin brings Metaview's hiring intelligence into Claude. Searching recruiting data is one part of that, and the listing also says users can analyze that data and extract insights from it. It names three further activities: querying conversations, sourcing candidates and starting outreach. By Metaview's account, the plugin therefore covers both looking into existing recruiting data and beginning contact with candidates.